The `stop_reason` of a Claude Messages API stream is `"refusal"` when a safety classifier has stopped the response. The stream closes normally with no error event, and the value comes only at the end. With the Python SDK:

```python
client = anthropic.Anthropic()
with client.messages.stream(
    model="claude-opus-5-6",
    max_tokens=1024,
    messages=[{"role": "user", "content": "Explain stack canaries."}],
) as stream:
    response = stream.get_final_message()

if response.stop_reason == "refusal":
    print("This response was stopped.")
```

This behavior is always on in the Messages API and applies to all models.